Before his firm signs up for a legal AI product found on Anthropic's marketplace, a vendor contracts attorney asks two questions: whose terms govern the product, and who stands behind the claims in its description?

The notice on the Claude Marketplace listing for Harvey answers both. By purchasing, deploying, accessing, or using the product, a customer agrees to comply with the provider's terms of service and with the terms of any applicable open source software licenses bundled with the product. Access or use alone is therefore enough to trigger that agreement. On the second question, providers are responsible for their product descriptions and product content, and "Anthropic does not warrant provider content is accurate, complete, or error-free." The attorney should read the provider's terms and any bundled licenses, and treat the listing's feature claims as the provider's.